Two services in a mushroom-foraging app call the Claude API: a chat screen and a nightly newsletter writer. When chat questions are declined, the logs name another model to try. The newsletter's declines never do, and a developer's retry helper crashes looking for that name.

The name is `recommended_model`, a field of `stop_details` on a refusal (a 200 response with `stop_reason: "refusal"`). It is present only on requests that set `fallbacks`. The chat screen sets that parameter and the newsletter writer doesn't, which explains the difference.

The helper needs two changes. It should treat `recommended_model` as optional and skip it when absent. It should also treat the value as a hint: the request might not be valid for the recommended model, so a retry sent there unchanged can fail, and the helper has to handle that outcome.